**Q: New to Claude Cowork. How do I give Claude our billing guidelines and budget spreadsheet for a law firm review, and where do the results end up?**

Use a working folder. Put your outside counsel billing guidelines and your matter budget tracker together in one folder on your machine. Then open the Claude desktop app, choose Add folder and select that folder. As an example, a folder named `Legal-Ops / OC-Review-Q2` could hold `outside-counsel-billing-guidelines.pdf` and `matter-budgets-FY26.xlsx`. Claude reads from the folder, and it writes its output back to the same place, so you will find the variance table and the talking points there.